**Letter to a new teammate taking over our Claude agents**

Hello Tomasz,

You will inherit two Claude API agents next week, and both depend on parallel tool calls, meaning several tool calls that Claude returns in one response. Here is what I learned while tuning them.

Our research agent needed only one extra line. For Claude 4 and later models, the basic system prompt addition is this sentence:

```text
For maximum efficiency, whenever you need to perform multiple independent operations, invoke all relevant tools simultaneously rather than sequentially.
```

A second strength exists: a longer block wrapped in `<use_parallel_tool_calls>` tags. That one is recommended if the default isn't sufficient, so keep it in mind if you see one call per turn where several would do.

The user messages that our app generates matter too. An afterthought such as "What's the weather in Paris? Also check London." is the weaker form. A single combined request, "Check the weather in Paris and London simultaneously.", encourages Claude to make both calls together. Nothing stops you from naming the mechanism outright: "Please use parallel tool calls to get the weather for Paris, London, and Tokyo at the same time."

Our coding agent is the special case, because it runs on Claude Fable 5.1. That model may issue fewer parallel tool calls than earlier models. The drop is most noticeable in long agent loops where nobody states which reads come next and the task only implies them, as in custom coding agents like ours, bash and text editor harnesses, and computer use. The remedy is an instruction in the prompt that tells the model to batch independent tool calls. Please don't spend time looking for the same effect in our plain lookup endpoints: standard function calling on Claude Fable 5.1 is unaffected.

Good luck,
Ines